A freelance illustrator has been sent a licensing agreement by a publisher, and the same week her landlord hands her a new lease. One paper concerns her work and the other her home, and she wonders whether a single tool could help with both.

The LegalZoom connector in the Claude marketplace is described as offering "Attorney guidance & tools for business & personal needs", so both her business agreement and her personal lease fall within its stated scope. It pairs two kinds of help, which the listing puts as "AI-powered document review meets attorney guidance." The review covers the document itself, and the guidance comes from attorneys when a matter needs one. She can connect it from the listing page with the "Add to Claude" button, which opens in a new tab.